**Which part of the Claude Managed Agents event stream tells me when inference is happening or when the grader is busy?**

The `span` namespace covers both. Event types use dot notation grouped by namespace, so filtering on the `span.` prefix collects them:

- `span.model_request_start`: model inference started.
- `span.model_request_end`: model inference completed.
- `span.outcome_evaluation_start`, `span.outcome_evaluation_ongoing` and `span.outcome_evaluation_end`: grader progress.

The three evaluation events belong to outcome-oriented sessions, where `user.define_outcome` starts a rubric-graded loop.

If you split type names on the dot, allow for one exception. The stream-only preview events `event_start` and `event_delta` don't follow the `{domain}.{action}` convention.